The security policy of the Anthropic SDK for Rust (SECURITY.md in anthropics/anthropic-sdk-rust) lists four things that belong in a vulnerability report. They are a description of the vulnerability, steps to reproduce it, its potential impact, and a suggested fix if the reporter has one. Reporters are asked to include as much of this as they can.